**"Select browser…" in Claude in Chrome**

"Select browser…" is an option under the `/chrome` command that Claude Code 2.1.154 provided for Claude in Chrome. It lets the user pick which connected browser to use. The release offered a second route to the same choice: the user can pick in-chat when a browser action runs while multiple browsers are connected.